To choose a replacement model automatically, Claude Desktop on third-party (3P) needs to know where the current work runs, meaning its region or gateway route. It gets that information from the model ID itself. Given `eu.anthropic.claude-opus-5`, the app looks at what surrounds the model's name and finds `eu.anthropic.`, which it treats as the region or route. This reading applies to the automatic switching available from version 20.10192.0, which continues work on another entry of `inferenceModels`, the list of models the picker offers, without prompting the user.